**I'm reading the raw SSE stream from the Claude Messages API with thinking titles on. Do I need to stitch fragments together, and why are some deltas blank?**

No stitching is needed. With thinking titles (beta status lines, enabled by `thinking.display` set to `"titles"` and the `thinking-display-titles-2026-12-01` header), each title arrives as its own `thinking_delta` within a `content_block_delta` event and ends in a newline:

```sse
event: content_block_delta
data: {"type":"content_block_delta","index":0,"delta":{"type":"thinking_delta","thinking":"Outlining the bulk copy and change capture step.\n"}}

event: content_block_delta
data: {"type":"content_block_delta","index":0,"delta":{"type":"thinking_delta","thinking":""}}
```

The stream can include events like the second one, whose `thinking` string is empty. Skip those so they don't wipe your status line. When a non-empty title comes in, display it as the latest status.